**Questions and answers on risk in the termination-review skill**

These answers describe `/termination-review`, a skill in the employment-legal plugin published in Anthropic's claude-for-legal repository.

*Why does the skill stop a non-lawyer before giving a go-ahead?*
Its stated reason is that terminating an employee carries legal consequences. According to the skill, claims for wrongful termination, discrimination, retaliation and wage-law violations all trace back to the way the decision is structured.

*Which warning signs does it single out for an attorney?*
When a non-lawyer has not yet consulted counsel, the brief that Claude prepares sets out in detail each high-risk flag the review surfaced. The flags it names are recent complaint, protected leave, protected class plus timing, whistleblower, thin documentation, comparator, and contract or handbook promise.

*If no flag fires, is the employer safe from being sued?*
No such promise is made. The skill says that it does not guarantee there will be no lawsuit. What it claims is smaller: catching the obvious problems lowers the risk.

*Does the skill keep the legal rules stored and recite them?*
It does not. Release rules and jurisdiction rules are not to be stated from memory, and each one is researched and cited when the review is run.

*What if the user has no lawyer to take the findings to?*
The skill directs that user to the professional regulator for a referral service. In the US that means the state bar. In England & Wales it is the SRA or the Bar Standards Board. For Scotland, Northern Ireland, Ireland, Canada and Australia it names the Law Society, and elsewhere the jurisdiction's equivalent body.